A developer at a hotel booking company lets a Cloud Run review summarizer reach the Claude API based only on its Google service account address. A teammate asks what happens if somebody deletes that account and later makes a new one with an identical address.

An email-only match cannot tell those two accounts apart. With Workload Identity Federation (WIF), a federation rule decides which Google identity tokens can be exchanged for Claude API access tokens, and for Google Cloud it should match two claims. The `email` claim is the readable service account address. The `sub` claim is the account's numeric unique ID, and Google never reuses it, so pinning it protects the rule against a recreated account with the same email. The `claims` object inside the rule's `match` block looks like this:

```json
"claims": {
  "sub": "104892101234567890123",
  "email": "inference-worker@my-project.iam.gserviceaccount.com"
}
```